A bike-share support tool runs on laptops with single sign-on, in CI, and on EC2. Its author was about to write a loader that hunts for AWS secrets in each place.

For SigV4 (Signature Version 4) authentication on Claude Platform on AWS, she configures AWS credentials by a method that the SDK supports. The AWS default credential provider chain includes:

- The `AWS_ACCESS_KEY_ID`, `AWS_SECRET_ACCESS_KEY` and `AWS_SESSION_TOKEN` environment variables
- The shared credentials file, `~/.aws/credentials`
- The shared config file, `~/.aws/config`, including SSO and `credential_process`
- Web identity through `AWS_WEB_IDENTITY_TOKEN_FILE` and `AWS_ROLE_ARN`, for IRSA and GitHub Actions
- ECS container credentials
- The EC2 instance metadata service (IMDS)

Her laptops match the config file with SSO, a GitHub Actions pipeline matches web identity, and the EC2 instances match IMDS. `aws sts get-caller-identity` confirms that the credentials work.